**Questions and answers about canva-creator's firm rules**

The canva-creator skill, part of Anthropic's small-business plugin, builds Canva designs for a social campaign from an approved brief. These questions cover the limits it places on Claude during asset inventory and design generation.

*Do email rows go through Canva?*
No. They skip the asset inventory in Stage 2, and before any Canva API call in Stage 3 Claude re-reads the calendar and removes each row whose `Path` is something other than `Canva (social)`.

*Can all the posts be generated at once to save time?*
The skill forbids it. Rows are handled singly with a 30-second pause between them, although the candidates and exports within one row run in parallel. The stated purpose is to remain well under Canva's limit of 100 requests per minute, with bursts capped at 3 generations and 3 exports per ~30 seconds, so that the owner does not hit quota mid-campaign.

*Would checking job status more often finish the work sooner?*
The skill says it would not. It sets polling at every 3-5 seconds and warns that tighter intervals only burn quota.

*Why not embed the thumbnail that an autofill response returns?*
Those `design.canva.ai` links expire within minutes, and as markdown images they turn into broken "Show Image" placeholders. URLs from `export-download.canva.com` or the `export-design` MCP tool are permanent and are the type to embed.

*Where may a price in a caption come from?*
It may come from the brief or from the value returned by the connected storefront. Memory is not an acceptable origin.